A hobbyist writing a vacation planner asks Claude to compare the weather in London and Tokyo. His Python script grabs the first tool request it finds in the reply, runs it, and moves on, so any other request in that reply goes unanswered.

A single assistant turn from the Claude API can hold more than one `tool_use` block, the content block in which Claude names a tool and its input. The Claude Cookbook notebook "Extended thinking with tool use", which runs Claude Sonnet 5.5 (`claude-sonnet-5-5`) through the Anthropic Python SDK, executes and answers all of them. It filters `response.content` by block type and iterates over every match:

```python
tool_results = []
for tool_use_block in (b for b in response.content if b.type == "tool_use"):
    tool_result = weather(tool_use_block.input["location"])
    tool_results.append({
        "type": "tool_result",
        "tool_use_id": tool_use_block.id,
        "content": json.dumps(tool_result),
    })
```

`weather` is the developer's own function, and each call adds one result to the list.